**Our self-hosted runner for Claude Code gets its config from a Kubernetes ConfigMap, mounted read-only. I heard an update changed something there. What do we check?**

Claude Code 2.1.339 (December 7, 2026) made a breaking change to how the self-hosted runner reads config mounted read-only from a Kubernetes ConfigMap or Secret. Before you update, review that config's settings, rules, hooks and `env`.

Two more requirements came with the release for Kubernetes-mounted config. Hook scripts need this mode:

```yaml
defaultMode: 0755
```

Also, if your setup has a step that links or copies the config into sessions, that step should add only the files that are absent. Both ConfigMap and Secret mounts are covered, so check whichever you use.